Volunteers at a housing charity notice that Claude is off in their intake channel on Slack, and nobody recalls changing it there. Dede, who maintains the charity's Terraform, suspects the choice was made higher up and wants to identify exactly where.

She reads the channel with the Anthropic Terraform provider's `anthropic_beta_claude_tag_slack_channel` data source for Claude Tag and sets `include_inherited = true`. The nearest settings level that sets `enabled` decides it, and `sources.enabled` names that level. Two of the levels above a channel carry an identifier:

- `sources.enabled.slack_parent_channel` carries `slack_channel_id`, the parent channel's identifier, starting with `slch_`.
- `sources.enabled.slack_workspace` carries `slack_workspace_id`, the workspace's identifier, starting with `slws_`.

Both strings are read-only. The `slws_` value is not Slack's own workspace identifier, which starts with `T` and appears in `slack.workspace_id`.